**Q: A Claude Code request timed out and the error event has no `req_...` ID. How am I supposed to identify that request?**

Use `client_request_id`. The `request_id` attribute on Claude Code's `claude_code.api_error` OpenTelemetry event is the server's API request ID, which looks like `"req_011..."`. A timeout or a connection error can end the request without the server ever producing one.

`client_request_id` is a UUID generated on the client side and sent with the request in the `x-client-request-id` header. Because it doesn't depend on a server response, it's available even for failures like timeouts and connection errors that never yielded a `request_id`.